**The three-entry `messages` list for continuing after `max_tokens` (Python)**

`messages` is rebuilt from scratch on each continuation attempt when a Claude Messages API response stops with `max_tokens`. It holds three entries: the original prompt from the user, an `assistant` message with all the text gathered so far, and a closing `user` instruction to continue. If the request enables Resumable Messages (beta), this approach can drop text.

```python
messages = [
    {"role": "user", "content": prompt},
    {"role": "assistant", "content": full_response},
    {"role": "user", "content": "Please continue from where you left off."},
]
```